A grant writer's search turned up last year's budget narrative, but the result shows only a short preview. She wants the entire document so she can reuse the wording, and her colleague who handles scripts asks whether to request it by link or by identifier.

The Glean endpoint `POST /rest/api/v1/getdocuments` fetches full document details, including text content, by document ID. The enterprise-search skill's API reference in Anthropic's anthropics/claude-tag-plugins repository lists `documentSpecs` as a required array with two entry shapes. `{"id": "..."}` is preferred, while `{"url": "..."}` works on real Glean only. The ID comes from the search result's `document.id`, which is index-wide.

```bash
curl -sS "${GLEAN_BASE_URL}/rest/api/v1/getdocuments" \
  -H "Authorization: Bearer ${GLEAN_API_TOKEN}" \
  -H "Content-Type: application/json" \
  -d '{"documentSpecs": [{"id": "12345"}], "includeFields": ["DOCUMENT_CONTENT"]}'
```

The `includeFields` entry asks for the full text.